A team building a Python site generator already has its own loop that sends messages to Claude, runs tools and returns results. They define tools as plain dictionaries and want page contents to show up token by token in a preview pane.

This is the case for a manual streaming loop: the SDK's tool runner, `client.beta.messages.tool_runner(...)`, is not in use, and per-token streaming with tools is needed. Set `eager_input_streaming: True` on each user-defined tool so that its input streams as generated.

```python
tools = [{
    "name": "write_file",
    "description": "Write text to a file at the given path",
    "eager_input_streaming": True,
    "input_schema": {
        "type": "object",
        "properties": {"path": {"type": "string"}, "contents": {"type": "string"}},
        "required": ["path", "contents"],
    },
}]

with client.messages.stream(
    model="claude-opus-5-6", max_tokens=64000, tools=tools, messages=messages
) as stream:
    for event in stream:
        if event.type == "input_json":
            print(event.partial_json, end="", flush=True)
```

The server no longer validates eagerly streamed input, so validate the parsed input before running the tool.